An HR lead is piloting a tool that ranks job applicants. She suspects it could treat some candidates unfairly, but the only word she has put on paper is "Bias."

That one-word entry falls short under the aia-generation skill, the AI impact assessment skill in the ai-governance-legal plugin from Anthropic's claude-for-legal repository. The skill marks "Bias" as "Too vague" and requires risks that are specific and tied to the system's design.

For illustration it offers this stronger wording: "Résumé scoring model trained on historical hires; if historical cohort was demographically homogeneous, underrepresented candidates may be systematically scored lower." The rewrite states what the model was trained on, the condition under which harm arises, and who is affected. It keeps the "if" and the "may," so it describes a possible outcome rather than asserting that one has occurred.